A deployment's `budget` in Claude Managed Agents (beta header `managed-agents-2026-04-01`) works as a template for session caps. Each time the scheduled deployment fires, the cap is copied onto the new session, which then behaves exactly like any budgeted session. Editing the deployment's budget therefore applies from the next fired session onward. Sessions that are already running hold on to the cap they were created with, and adjusting one of them requires that session's own update.